**Letter to a new product manager: recognizing a promptable product on Claude Platform**

Welcome to the team. You asked how to tell quickly whether something we build with Claude is a promptable offering or a non-promptable one. The classification rests on what end customers, the people using the finished product, are able to do with it. I find it easiest to keep six typical promptable products in mind.

Two are assistants. With a coding assistant, the end customer describes any feature, fix, or script and receives code and explanations. With a general-purpose assistant, they ask anything and receive Claude's answers as written. An assistant built for one profession still belongs here when its users can ask it anything.

Two hand control to the customer directly. In a model gateway, or any resale of API access, customers send prompts they wrote and Claude's responses are passed through. In an agent or app builder, customers write the instructions for their own agents and get whatever those agents produce.

The last two generate content. A video generator accepts any scene the customer describes and returns a video of it. An open-ended drafting tool takes a request for a document, then lets the customer direct edits to any part, so the text can go toward any subject they steer it to.

One caution before you use this list. Each entry is a typical version of its product, classified with the test Anthropic publishes under "Promptable and non-promptable offerings." A product of ours might share a name with one of these and work differently. In that case, write down what our end customers can actually do and classify from that description.